`could not be checked`, like `lacks privileges`, is startup log text meaning that the database role used by self-hosted Claude Managed Agents servers needs privileges on the new risk detection tables. On Kubernetes, put the role's name in `migrate.grantTo` in your values file, and apply the change. If you run `cma-server migrate` yourself, set `CMA_STORE__MIGRATE_GRANT_TO` to the servers' role and run the command as the role that owns the tables. Restart the servers once that's done.